Only one Mythos version, Claude Mythos 5.1, is listed for adjustable thoroughness and token use in all three Bedrock lists. Claude Mythos 5.2 joins it on the Amazon Bedrock (bedrock-runtime) Messages API and in Amazon Bedrock Managed Agents. Claude Mythos 5 joins it on the Amazon Bedrock Messages API, where Claude Mythos 5.2 is absent. Each of these lists records which models support the effort parameter on that platform and API.